A platform engineer, Hollis, notices that a one-line fix runs the same tests and waits for the same approvals as a large change. She asks how a mature team would decide these things per change. Anthropic's article "The path to an AI-native SDLC" covers this at the Run level of the Deploy stage, the level where people set limits or policies instead of prompting or approving each item.

Teams at Run use test impact analysis to choose which tests to run on each PR. PR Steward (beta) works on review feedback and failed CI checks. Claude Approvals (beta) uses rules and risk levels set by the team to decide who needs to approve each change and when Claude can approve it. Hollis's team would write those rules and risk levels itself, and they would determine whether her small fix needs a person's approval.